Fatima analyzes operations for a university advising office. She wants usage figures from Zoom's booking system, and she also needs to retrieve one student's submitted response to a form that routes bookings.

Two single-operation tags in the Zoom Scheduler API cover these needs, per the Scheduler reference of the Zoom plugin (a partner-built Claude plugin in anthropics/knowledge-work-plugins):

```
GET /scheduler/analytics                                      report_analytics
GET /scheduler/routing/forms/{formId}/response/{responseId}   Getroutingresponse
```

The first, under the analytics tag, is summarized as "Report analytics". The second sits under the Routing Forms tag with the summary "get routing response", and its path needs both a `{formId}` and a `{responseId}`. Its operation ID, `Getroutingresponse`, is written with a capital G and no underscores, unlike `report_analytics`, so Fatima should copy it exactly.